Is the problem on one screen or on everyone's? A developer at a snow-plow dispatch service cannot save a security sign-off because of a notice that a note may not have loaded, and he wants a cheap test before escalating.

A colleague can provide one. On the Security posture page in claude.ai, "This attestation may have a comment that couldn't be loaded" has more than one cause. In one, the page could not load the comments for him; a reload can end the message, and another member might open the page without it. In the other, one stored comment cannot load, and every member gets the message. He should reload first. If the message remains, he should contact the Anthropic account team and ask another member who can attest whether it appears for them. He should not clear the attestation, as that irreversibly deletes any comment.